`isDesktopExtensionDirectoryEnabled` is a Claude Desktop device key, meaning a setting that a device management tool installs on a computer. With the value `false`, members can't install desktop extensions (local MCP servers) from the directory, including the extensions their organization uploaded, and extensions they already installed from the directory stop getting updates. One route stays open: while the organization's desktop extension allowlist is off, members can still install an `.mcpb` file that they have.